"Wrong answers are costly, so shouldn't each one be graded?" For a support, Q&A or solver agent on Claude Managed Agents (beta), no. Skip the per-answer grading, skip checker agents, and skip a client-side loop that re-checks replies, even where accuracy is important. Replies and short answers are driven by `user.message`. The picture changes when a request becomes a deliverable of its own, for example one PR for each issue. That request's session does get an outcome, the rubric-graded goal set by `user.define_outcome`.